The Zoom plugin's iOS pointers page (`references/ios.md` in the meeting-sdk skill, within Anthropic's knowledge-work-plugins repository) lists what to capture when debugging join failures in an iOS app built on the Zoom Meeting SDK. There are three items: the SDK version, the return codes from init and from join, and any confusion between the meeting number and the meeting UUID.